Up to 100 results, ordered by most recent update, come back from a ClinicalTrials.gov search run through the Clinical Trials MCP connector. The search can go by condition, intervention, sponsor, location, status or phase, and a geographic radius search is supported as well. In the tool reference of the Prior Authorization Review Skill, part of Anthropic's anthropics/healthcare repository, the tool that does this is named `trials_search`.